### Telling the Claude Tag API which kind of credential you're sending

*There seems to be just one "add credential" call for a Claude Tag Bundle. How does it know whether I mean a header token or a username and password?*

It reads `auth.type`. Set that to the type's name, then place the type's own fields alongside it in the same `auth` object:

```json
{"type": "basic", "username": "YOUR_USERNAME", "password": "YOUR_PASSWORD"}
```

Four types can be added, updated and deleted through the API:

- `bearer` adds HTTP headers.
- `basic` sends an HTTP Basic username and password.
- `gcp_service_account_key` uses a Google service account.
- `oauth2_jwt_bearer` exchanges a signed JSON Web Token for an access token.

Only Claude Enterprise organizations have access to the Claude Tag API, which is in beta.